On her first morning with a QuickBooks project, a contract engineer tries to link her coding assistant to Intuit's developer tools. She expects a login window to open, but none appears, and the connection is marked as still needing authentication.

Her case belongs to `connect-to-intuit-developer-platform`, one of the components of the Intuit Developer plugin in the Claude marketplace. According to the plugin's listing, this component connects Claude Code or Codex to the Intuit Developer Platform and diagnoses platform-session access, so it applies whichever of those two tools she uses. Its listed uses include the first connection, browser MCP OAuth (the browser-based authorization of the MCP connection), a missing login window and a `needs-auth` state. Her symptoms match several items on that list: she is connecting for the first time, the login window is missing, and the state is `needs-auth`.